Writing an on-call runbook for a hotel's guest-messaging assistant, an engineer reaches a blank heading: "What to do when Claude traces arrive incomplete or not at all." The company receives traces at a destination that an administrator added in the Console.

That setup is Claude Platform's OpenTelemetry API tracing, and its behavior is documented at `https://platform.claude.com/docs/en/manage-claude/opentelemetry/api.md`. The page gives the delivery rules, the limits and the delivery errors, which are the three things the runbook heading needs.

Two more topics on the same page deserve runbook entries. Workspace selection is worth checking when one team's traffic seems absent, and `traceparent` propagation is the topic to read when Claude's traces appear unconnected to the assistant's own. The page also explains adding a destination through the Admin API or the Console.